Lena maintains a desktop extension that her publishing company owns. A coworker reports that it started behaving differently last week, and she suspects that someone pushed an update. Her search of the activity records for extension uploads filtered only on `desktop_extension_uploaded` and showed nothing recent.

She needs a different activity type from the Compliance API's feed. `desktop_extension_version_uploaded` records the upload of a new version of an existing org-owned desktop extension.

```http
GET /v1/compliance/activities?activity_types[]=desktop_extension_version_uploaded
```

The record includes `extension_id`, which Lena matches to her extension, and `version`, which tells her what was uploaded. It may also include an `attestations` array, which is optional. With the `actor` field and the optional `created_at` value, she can see who uploaded the update and compare its time with the coworker's report.